Disappointment around week five, after a first week that felt magical, is what Daniel Jacobson warns awaits teams that leave their setup generic and skip investing in scaffolding. Jacobson, who directs product management for Developer Products at HubSpot, holds that better information scaffolding often compounds as much as better models, or more. The remedy, Jacobson's third tip for Claude Cowork in Anthropic's Q&A, is to regard personal and team knowledge bases as architecture, and to combine skills, connectors and structured memory so Cowork becomes a thinking partner instead of a chatbot.